**Upgrading a Bedrock app to Claude Mythos 5.2. Just change the model and keep my feature checklist?**

Redo the checklist. Amazon Bedrock serves Claude Mythos 5.2, and Claude Fable 5.2 as well, on a single endpoint: `bedrock-runtime`. A feature being listed as available on Bedrock in general therefore doesn't tell you whether these two models get it. What they lack is set out in the documentation page for the `bedrock-runtime` endpoint, so compare your checklist against that page.

Automatic prompt caching is the one exception to reading it from that page, and its rule is known: on `bedrock-runtime`, a top-level `cache_control` returns a 400, so use explicit cache breakpoints.